`subject_prefix` and `condition` give an Anthropic federation rule three ways to match a SPIFFE ID, the URI in a JWT-SVID's `sub` claim, for Claude API access. `subject_prefix` treats the URI as opaque text and accepts an exact value such as `spiffe://prod.example.com/ns/inference/sa/worker` or a prefix ending in `*` such as `spiffe://prod.example.com/ns/inference/*`. A `condition`, written in Common Expression Language (CEL), covers more complex patterns. Keep the match as specific as the workload allows. The wildcard is appropriate only when every workload registered under that path should map to one Anthropic service account.